While updating a systems diagram for a university research office, a technical writer named Joon hits two blank boxes. When a staff member types a question into the new desktop assistant, which service runs the model that answers it? And where do past conversations end up?

The office uses Claude Desktop through Microsoft Foundry. Anthropic's June 22, 2026 announcement of the beta of Claude Desktop on AWS, Google Cloud, and Microsoft Foundry answers both questions. Inference, the step in which the model processes a request and produces a reply, goes through the cloud provider that the organization configures. Conversation history is stored locally. Joon therefore draws the request arrow from the desktop app to Microsoft Foundry, since that is the provider the office configured, and places the history box on the local machine. An organization that configured AWS or Google Cloud would point the arrow there instead.